An open-source maintainer, Fatima, is modernizing an old library over the next three weeks, and the job breaks into dozens of tasks. She has been leaving her laptop on overnight so Claude Code can keep going, and she tracks every session in a spreadsheet.

Projects in Claude Code match each part of her situation. They fit work that spans many tasks over days or weeks, that should keep running when the machine is off, and that a person would rather describe once than dispatch and track session by session.

Fatima describes the effort in one ongoing conversation at claude.ai/code or in the desktop app. Claude starts parallel sessions, called threads, which run in the cloud unless she asks for them on her computer through Remote Control. Projects are in public beta on Pro, Max, Ultra, Team, and Enterprise.